**Q: Where does `/claude-api build-eval` put its output?**

Look in `.claude/hillclimb/<flow>/`, where `<flow>` stands for the name of the flow being evaluated. The eval's artifacts are kept there, including the `report.html` viewer, and the transcripts recorded during runs go into `traces/`.

That directory may not hold everything. The runner (the script that calls your Claude app on each input) and the input files can live elsewhere in your codebase, because the workflow fits the eval to your existing structure instead of imposing a layout. When you size up or commit the eval, include the runner and input files from wherever they are, along with `.claude/hillclimb/<flow>/`.